A help-desk vendor is adding a small retailer to its Claude-powered ticket assistant on Amazon Bedrock. The retailer wants the standard service, without the special storage arrangement that larger clients chose. The developer needs to know what to register and what to send.

The vendor is an Enterprise Frontier Safeguards (EFS) platform; EFS keeps retained prompts and responses in customer-controlled storage. For an end customer without EFS, the platform creates a user profile (the record identifying that customer to Anthropic) without the attestation. Requests then send only the user profile ID and name no project. In the Anthropic Python SDK:

```python
from anthropic import AnthropicBedrock

client = AnthropicBedrock(aws_region="us-east-1")

message = client.messages.create(
    model="us.anthropic.claude-fable-5-2",
    max_tokens=128,
    messages=[{"role": "user", "content": "Hello"}],
    user_profile_id="uprof_011CZkZCu8hGbp5mYRQgUmz9",
)
```

The `X-Amzn-Bedrock-ProjectIdentifier` header is left out. Because this is a Claude Fable model, the account's retention mode must also be `aws_review` in that Region.